**Which Claude models can stream a summary of their thinking?**

*I've only seen this done with `claude-opus-5-6`. Is it Opus-only, or will Sonnet, Haiku and older versions work?*

It reaches well beyond Opus. Streaming thinking summaries, which shows a summary of Claude's reasoning as it arrives and then the answer, is supported on these 20 models:

- **Fable:** `claude-fable-5-2`, `claude-fable-5-1`, `claude-fable-5`
- **Mythos:** `claude-mythos-5-2`, `claude-mythos-5-1`, `claude-mythos-5`, `claude-mythos-preview`
- **Opus:** `claude-opus-5-6`, `claude-opus-5-5`, `claude-opus-5`, `claude-opus-4-8`, `claude-opus-4-7`, `claude-opus-4-6`, `claude-opus-4-5-20251101`
- **Sonnet:** `claude-sonnet-5-6`, `claude-sonnet-5-5`, `claude-sonnet-5`, `claude-sonnet-4-6`
- **Haiku:** `claude-haiku-5-5`, `claude-haiku-4-5-20251001`

Timing is not identical everywhere: Claude Opus 5.6 and Claude Sonnet 5.6 deliver the summary after their reasoning ends.